Skills and MCP integrations were the two means by which Bristol Myers Squibb (BMS) codified its design patterns and technical stack into Claude Code, the tool it had rolled out to its developers and data scientists. Anthropic's case study credits this with more consistent output and faster developer onboarding. At the time of the case study, BMS was exploring how to extend the same model to scientists, manufacturing teams and sales representatives, so that they could ramp up faster and focus on higher-value work.